A developer facing an unfamiliar framework or a choice between architectures can do the research in a chat with Claude and weigh the trade-offs there. The next step happens in Claude Code, Anthropic's coding agent, where the developer implements production-ready code in the terminal or builds the architecture that was chosen. Anthropic used these workflows on August 20, 2025 to illustrate premium seats, the Team and Enterprise plan seats that include both Claude and Claude Code.